For Go applications on Microsoft Foundry that authenticate with Microsoft Entra ID, the Anthropic Go SDK accepts an `AzureADTokenProvider` on the config instead of an `APIKey`; `Resource` is set in either case. Key-based setups can supply their values through the environment:

```bash
export ANTHROPIC_FOUNDRY_API_KEY="your-api-key"
export ANTHROPIC_FOUNDRY_RESOURCE="your-resource"
```

The config type is `foundry.ClientConfig`, from `github.com/anthropics/anthropic-sdk-go/v2/foundry`, and the client comes from `foundry.NewClient(cfg)`.